Access for Terraform on Claude Models on Google Cloud (Anthropic managed) depends on the account behind your Application Default Credentials, which the Anthropic provider uses to authenticate once `platform` is `"google_cloud"`. Give that account an IAM role on the project. Then check what the configuration manages. If it includes something that affects the organization as a whole, such as a workspace (`anthropic_workspace`) or an external key (`anthropic_external_key`), the role those resources need is `roles/claude.admin`.